A site reliability engineer already watches her company's services in an observability platform with dashboards her team knows well. She is asked how long Claude Cowork requests take and roughly what they cost, and she doesn't want to check yet another console.

A Claude Enterprise organization can use OpenTelemetry to stream Cowork events into the observability tools it already runs. The events include each request's model, token counts, estimated cost, and duration, so she can chart request times and token use next to her other metrics. Two details matter when she reads the results: the stream carries Cowork events, and the cost in each event is an estimate. For daily activity per member in her own tools, the Analytics API is the other option, and only the Primary Owner can turn it on and create the key.